**Worked example: adding, limiting and observing connectors in Claude Cowork**

Suppose a company on the Enterprise plan wants Claude Cowork to work from its meetings, and its admin wants to control and follow connector use. Three features that Anthropic announced on April 9, 2026 apply.

**Adding Zoom.** Zoom launched an MCP connector for Claude Cowork on that date, and the company adds it from the connector directory in Claude's settings. The connector delivers AI Companion meeting summaries and action items, along with transcripts and smart recordings, which teams can use to create agentic workflows in Cowork.

**Limiting actions.** In the admin console, per tool connector controls let the admin restrict the actions available within each MCP connector. For a given connector, the admin might keep read access and disable write operations. The choice takes effect for the whole company, because these permissions apply org-wide.

**Following activity.** OpenTelemetry (OTEL) is available on Team and Enterprise plans, so the admin configures it, again from the admin console. Claude Cowork emits events for tool and connector calls, for files read or modified, and for skills used. The events also cover whether each AI-initiated action was approved manually or automatically.

**Using the events elsewhere.** If the company runs Splunk or Cribl, the events fit there, since they are compatible with standard SIEM (security information and event management) pipelines like those two. To match an OTEL event with Compliance API records, the admin uses the user account identifier that both share.